**Stopping plugin auto-update across an organization in Claude Code**

*Q: I administer Claude Code for a few hundred developers. Is there one switch that stops plugins from updating themselves, no matter which marketplace they came from?*

Yes. Put `DISABLE_AUTOUPDATER` in the `env` block of your managed settings, the policy every machine in the organization reads:

```json
{
  "env": {
    "DISABLE_AUTOUPDATER": "1"
  }
}
```

That turns plugin auto-update off for all marketplaces, but it also halts updates to Claude Code itself. If what you want is to freeze Claude Code while plugins keep updating, add a second variable beside it:

```json
{
  "env": {
    "DISABLE_AUTOUPDATER": "1",
    "FORCE_AUTOUPDATE_PLUGINS": "1"
  }
}
```

One exception remains: plugins that use a `command` source aren't covered by `DISABLE_AUTOUPDATER`.